**Diagnosing missing telemetry from an Agent SDK application**

When nothing shows up at your collector and the Claude Agent SDK reports no problem, you need the OpenTelemetry exporter's own errors. TypeScript applications read them through the `stderr` option, and Python applications use the `stderr` callback. They become available once you add one variable next to your exporter settings: `CLAUDE_CODE_OTEL_DIAG_STDERR`, set to `1`.

```typescript
const otelEnv = {
  CLAUDE_CODE_ENABLE_TELEMETRY: "1",
  OTEL_LOGS_EXPORTER: "otlp",
  CLAUDE_CODE_OTEL_DIAG_STDERR: "1",
};
```